While comparing collaboration plugins for Claude, a front-end engineer named Luis wonders whether one of them lists any tools beyond messaging and membership. He is looking for names that refer to interface pieces.

Jetpost, the Claude marketplace plugin described as a shared inbox for a user, their team and their AI, has such a group. Seven of its listed tools name applets, components or a UI spec:

```
add_applet
edit_applet
get_applet
add_components
get_note_components
move_component
get_ui_spec
```

Three of the names contain "applet": `add_applet`, `edit_applet` and `get_applet`. Another three refer to components: `add_components`, `get_note_components` and `move_component`. The remaining one, `get_ui_spec`, names a UI spec. Luis can record these seven in his comparison next to Jetpost's other listed tools, such as `create_note` for notes and `create_workspace` for workspaces.